**An old blog post about Claude Code talks about "global" and "project" scopes for MCP servers, but its "project" scope doesn't sound like the one that uses `.mcp.json`. What am I missing?**

The word "project" changed meaning across two Claude Code releases, both dated April 2, 2025. Version 0.2.49 renamed the existing MCP (Model Context Protocol) server scopes: the previous "project" scope became "local", and "global" became "user".

Version 0.2.50 then introduced a new scope that reused the name "project". This one let you add MCP servers to `.mcp.json` files and commit them to your repository. When reading a post written before 0.2.49, translate its "project" as "local" and its "global" as "user". To keep servers in the repository, the newer "project" scope is the one that fits.